To show which products drive a company's growth and how its revenue mix shifts, an equity research initiation report uses a stacked area chart. To show how revenue divides among regions over time, it uses a stacked bar chart. The initiating-coverage report template in Anthropic's anthropics/financial-services repository flags both as critical, naming them Revenue by Product/Segment (Chart 2) and Revenue by Geography (Chart 3).